**A code review flagged `amount="75000"` in our Claude Enterprise script as giving one engineer $75,000 a month. Is the reviewer right?**

The reviewer is off by a factor of 100. The Spend Limits API expresses `amount` as a string in minor units of the billing currency, so in a USD organization `"75000"` is 75,000 cents, or $750.00.

```python
import anthropic

client = anthropic.Anthropic()

spend_limit = client.beta.organization.spend_limits.set(
    scope={"type": "user", "user_id": "user_01AbCdEfGh"}, amount="75000"
)
```

This Python SDK call, made with an Enterprise Admin API key holding `write:spend_limits`, returns a `spend_limit` object. Its fields are `id` (such as `spl_01RsTuVwXyZaBcDeFgHiJk`), `created_at`, `updated_at`, `scope`, `amount`, `currency`, and `period`, which reads `"monthly"`.